# Checklist: Adding a Workflow That Calls Claude to claude-code-action

The CLAUDE.md of `anthropics/claude-code-action` requires three protections on every workflow job in that repository that calls Claude. An automated check backs them up.

**Runner.** Place the job on the egress-firewall runner, which is GitHub-hosted and filters outbound network traffic. A job that calls Claude should not be moved to another runner.

```yaml
runs-on: ubuntu-24.04-firewall
```

**Allow list.** GitHub's firewall allows some hosts by default, and `.github/egress-firewall.yaml` names the further hosts these jobs may reach. Follow that file's header when adding a host, and keep the setting that makes the firewall block the rest:

```yaml
mode: enforce
```

**Permission mode.** Pass `--permission-mode auto` in `claude_args` on each step that runs the Claude Code action, whether it uses `anthropics/claude-code-action` or the repository's own `./` or `./base-action`. According to CLAUDE.md, a tool call that needs permission and is not covered by the allowed tools then goes ahead only when Claude Code's safety review passes it. Select `claude-opus-4-6` or newer, because an older model causes Claude Code to fall back to its default permission mode.

**Automated check.** `.github/workflows/workflow-hardening.yml` examines jobs that run the Claude Code action or mention `ANTHROPIC_FEDERATION_RULE_ID`, and it fails when one lacks the firewall runner or auto mode. It also fails if the allow list is missing or empty, if `mode: enforce` is not set, or if a listed host contains `*`.

**Manual review.** The check cannot see jobs that reach Claude by another route, so inspect each new workflow by hand too.